An electrician who drives between jobs all day worries about one thing in particular: a drafted reply that offers a homeowner a visit at an hour when he is already booked across town.

The speed-to-lead skill in Anthropic's Small Business plugin addresses this directly. It tells Claude to read the live calendar before offering meeting times, and to respect both working hours and travel time between jobs. Suggesting plausible-sounding times without reading the calendar is listed as the bad approach. If no calendar is connected, Claude is told to ask the prospect for their availability instead of inventing slots.

The skill's gotchas file explains the cost. The prospect picks Thursday, the owner is already booked, and now a second exchange and an apology are needed, at exactly the moment fast response was supposed to be the advantage.